**`plugin_not_available` (Claude Tag API)**

`plugin_not_available` is returned with status `400` when a request adds a plugin ID to a Bundle and that ID names no plugin the organization can add. It belongs to the Claude Tag API, a beta for Claude Enterprise organizations only.

```text
plugin_ids: names a Plugin that is not available to the organization
```

Check each ID in `error.details.plugin_ids` against the conditions for adding plugins. When the error arrives right after you upload the plugin, retry once the plugin's content scan has finished.